A lawyer who usually practices in California takes over a New York matter and wonders whether a stock list of what must be proven will hold there. The guardrails of the /claim-chart skill, part of the litigation-legal plugin in Anthropic's claude-for-legal repository, state that elements are jurisdiction-specific. The skill's template library is only a baseline, and the controlling pattern jury instruction or statute controls.

In civil mode, Claude is told to consult `references/element-templates.md` for the baseline element list and to confirm the controlling pattern instruction or statute with the user before mapping any evidence. Examples of pattern instructions named by the skill include CACI, NYPJI and federal circuit pattern charges. The authority used is then recorded on the spreadsheet's `_elements` sheet, where a reader can see where the elements came from.